# `CLAUDE_CODE_EXPERIMENTAL_CODE_MODE`

`CLAUDE_CODE_EXPERIMENTAL_CODE_MODE` is the variable to check when Code Mode, Claude Code's experimental feature for making tool calls from JavaScript, doesn't start and the session prints no line about it. The value should be `1` in your shell or in your user settings. Remove any `0` from those two places and from any file passed with `--settings`. Before looking at the variable, confirm the version, because anything older than v2.1.323 needs an update:

```bash
claude --version
```